A developer who sells a shift-scheduling assistant to factories deploys it inside whichever cloud each customer already uses. Her configuration file has a single switch labelled "AWS or Google", and she assumes that two code paths will cover every customer.

Claude's SDKs need four entries in that switch, because each cloud route to Claude has a client class of its own:

- Claude in Amazon Bedrock uses `AnthropicBedrockMantle`.
- Amazon Bedrock through `bedrock-runtime` uses `AnthropicBedrock`.
- Claude Platform on AWS uses `AnthropicAWS`.
- Claude Models on Google Cloud (Anthropic managed) uses `AnthropicGoogleCloud`.

Three of the four routes are on AWS, so "we run on AWS" does not identify the client. She asks each factory which route it uses, records the answer in the configuration, and takes the client for her SDK language from that route's documentation page.